A geology consultancy's server approves any claude.ai upload that carries a "Public" label. One very large survey report has that label, yet it was refused, and the server's log has no entry for it.

The order of steps explains this. In a file check, the Inference hooks feature in beta for Claude Enterprise, Anthropic applies the organization's size limit first and reads sensitivity labels afterward. A file over the limit gets no file frame, the request that would describe it to the AI security server, so the label rule never ran. Anthropic refuses such a file by default.

Three cases change the outcome: shadow mode, an upload outside the rollout percentage, and the **Allow with no check** option. In each, Anthropic doesn't refuse the oversized file, and it still sends no file frame. Choosing **Allow with no check** would let the report through, along with other oversized files, unchecked.